Sometimes the right worker for a piece of a task is another instance of the same agent, for example when several sources need researching in parallel. A Claude Managed Agents coordinator (beta) can do this without a second stored agent: it spawns copies of itself, each running in its own thread, a context-isolated event stream within the session. The roster entry that permits it is `{type: "self"}`, allowed once in `subagents.predefined_agents`. This Python roster pairs it with an existing `reviewer` agent:

```python
"predefined_agents": [reviewer.id, {"type": "self"}]
```